Most of the value of a structured intake comes from separating two states that elsewhere get lumped together as "incomplete". That is the claim of the registers reference in Anthropic's Claude for Manufacturing plugin. The two states are a field that was never stated and a field stated contradictorily in two places. To preserve the distinction, the plugin's customer-inquiry-intake skill maintains a missing register for the first kind and a separate ambiguous register for the second.